Message threads and Message Batches aren't eligible for zero data retention (ZDR) on Claude Platform. Enabling Resumable Messages does not change that, and neither does leaving them off. Resumable Messages, the beta feature that lets one assistant turn span several requests with a resumption token, are themselves eligible for ZDR, but that eligibility does not carry over to message threads or Message Batches.